On call one evening, a site reliability engineer named Lena tries to stop a bulk job on Claude and gets back HTTP 400. Her script logs only the status number, so she cannot tell what went wrong.

The detail she needs is in the response body. The beta Cancel a Message Batch endpoint of the Claude API, `POST /v1/messages/batches/{message_batch_id}/cancel`, has two listed error codes, and both use HTTP status 400:

- `claude_code_key_creator_not_member`
- `organization_on_hold`

Each code arrives as the value of `error.details.error_code`. Because the status is the same for both, Lena's script should log that field to tell them apart. It should also handle the general HTTP errors, which any Claude API method can return in addition to these two.